The observability platform, in Anthropic's article "Don't let infrastructure slow down your agent build," handles agent transcripts, the records of each tool call, what came back, and what the agent decided next. The week-one request for it covers approved storage for transcripts, a policy on who can see them and how long they are kept, and a place to host the platform. Compliance and platform teams usually own it. Deciding how sensitive the transcripts are and getting approval to deploy can slow it down.